**Anatomy of a Registered Tool in the v1 MCP TypeScript SDK**

The mcp-builder skill in Anthropic's anthropics/skills repository includes a Node/TypeScript MCP Server Implementation Guide. It covers v1 of the TypeScript SDK for MCP (Model Context Protocol) servers, `@modelcontextprotocol/sdk`, and is meant only for projects that already depend on v1; new servers should follow the v2 guide. Its main illustration is a made-up tool, `example_search_users`.

A tool is registered with `server.registerTool(name, config, handler)`. The first argument is the tool's name. The second is a config object with `title`, `description`, `inputSchema` and `annotations`. The third is an async function that does the work.

```typescript
type UserSearchInput = z.infer<typeof UserSearchInputSchema>;

server.registerTool(
  "example_search_users",
  {
    title: "Search Example Users",
    description: `...`,
    inputSchema: UserSearchInputSchema,
    annotations: {
      readOnlyHint: true,
      destructiveHint: false,
      idempotentHint: true,
      openWorldHint: true
    }
  },
  async (params: UserSearchInput) => { /* ... */ }
);
```

The description opens by saying what the tool does and what it does not: it searches users and does not create or modify them. Four labeled parts follow. Args gives each parameter's type and meaning, plus range and default where relevant. Returns lays out the JSON output schema with a comment on each field. Examples lists "Use when" cases and one "Don't use when" case that points to `example_create_user`. Error Handling lists the messages returned, such as those for a 429 rate limit or an empty result.

Annotations are four boolean hints about the tool's behavior. For this read-only search, `readOnlyHint`, `idempotentHint` and `openWorldHint` are `true`, and `destructiveHint` is `false`.

The handler's parameter type is not written by hand. Zod, the runtime validation library, supplies `z.infer`, which produces `UserSearchInput` from the schema. Because the Zod schema handles input validation, the handler works with parameters that have already been checked.